**Q: Last night's batch on Claude Opus 5.6 shows every request as `succeeded`, and we paid for all of them, yet a few results have unusable JSON. How is that a success?**

Check those results for `stop_reason: "schema_enforcement_failed"`. On Claude Opus 5.6 and Claude Sonnet 5.6, when structured output (a reply held to your JSON schema) never matches the schema, the Claude API doesn't treat it as a request error. The response is a billed HTTP 200 with that stop reason, and a batch reports it as `succeeded`.

The SDKs follow suit: they neither retry the response nor raise an API error. Your code has to detect it by reading `stop_reason`. Amazon Bedrock differs, returning a 400 for this failure, or an `error` event on a stream.